On his new computer, Rafael, a market analyst, opens a task from last quarter and finds the conversation intact but the large reports it produced gone. His old computer hadn't been updated in a long while when he made the zip.

Exports from Claude Desktop on third-party (3P) versions before 6.6395.0 can leave out the attached files or output files of a chat or task. Those versions skip all of a session's attached files, or all of its output files, when either set totals more than 100 MB.

Rafael gets the missing files with a new export, so he updates the old device first. A different cause has a different fix: if attached files were skipped because the new device had little free disk space, he frees space and imports the same file again.